The example `/quick-fix` slash command in the command-development skill of Anthropic's plugin-dev plugin gives Claude a four-step approach and four constraints on the result. Claude is told to identify the issue, locate the relevant code, propose a fix and explain it, then report the code changes with file paths and line numbers. The instructions read:

```markdown
**Approach:**
1. Identify the issue
2. Find relevant code
3. Propose fix
4. Explain solution

Focus on:
- Simple, direct solution
- Minimal changes
- Following existing patterns
- No breaking changes

Provide code changes with file paths and line numbers.
```